**Planning our Cyber Verification Program rollout on Google Cloud. Is linking the project the last item on my checklist?**

Add one more item after it. For the Cyber Verification Program, linking in Anthropic's Verification Portal leaves a further step on a Google Cloud project or an AWS account: you turn on program access for the linked account. The end of your checklist should therefore read: click **Verify**, follow any prompts and click **Done**, confirm that the status is **Linked**, and then turn on program access. The Linked cloud accounts page at https://platform.claude.com/docs/en/manage-claude/linked-cloud-accounts covers turning it on. Earlier in the process, make sure that you link from the Anthropic organization that has the program or is applying for it.